**Retiring a vendor's connector and the sign-ins left behind**

A marketing agency has dropped its scheduling vendor. Lucia, the operations lead who administers Claude Desktop on 3P (third-party), removed the vendor's plugin and considered the matter closed. A colleague asks whether everyone's logins to that vendor are gone too.

They aren't. In Claude Desktop on 3P, removing a plugin, or blocking its remote MCP server with `allowedPluginMcpServers` or `deniedPluginMcpServers`, means that new sessions don't connect to the server. Sign-ins that users already made stay on their devices and aren't revoked.

To end those sign-ins, Lucia has to revoke them at the server's authorization server, the service that handled the OAuth sign-in. A full retirement has two parts: block the server or remove its plugin so new sessions stop connecting, and revoke the existing sign-ins at the authorization server.